Fifty to 100 sample tickets is the window in which a Claude-based ticket routing system should reach satisfactory accuracy on a newly added ticket type. A team checks this by adding new kinds of tickets and timing how long accuracy on those categories takes to hit an acceptable threshold, for instance above 90 percent. This criterion, which also covers shifting ticket patterns, goes by the name adaptation speed.